Adaptive thinking plus an effort level is the replacement for a thinking budget (`budget_tokens`) when Messages API code migrates to Claude Sonnet 5.6. With `thinking: {"type": "adaptive"}`, the model determines when and how much to think, and `output_config.effort` controls the amount. No fixed mapping converts an old budget into an effort level. The way to choose is to test two or three levels, with `medium` as the first one tried.